A freelance job board has a long rulebook for listings, and its enforcement depends on who is on shift. The morning reviewer rejects vague pay descriptions that the evening reviewer approves. Employers have noticed, and some accuse the site of favoritism.

Needing consistent policy decisions is one of the indicators for using Claude for content moderation instead of a traditional machine learning or rules-based approach. Claude's advanced reasoning capabilities let it interpret complex moderation guidelines and apply them uniformly. That consistency helps ensure that all content is treated fairly, and it reduces the risk of inconsistent or biased decisions, the kind that can undermine user trust.

The job board's developer would gather listings that should be flagged and listings that should pass, paying attention to borderline ones, turn them into a well-defined list of categories, and write a prompt that states those moderation requirements for Claude.